**Q: Where should I host the Agent Battle event server, and what are the commands?**

The event server README in anthropics/cwc-workshops recommends Fly.io, its hosting option A. The reasons it gives are a stable URL, a cost of about $5 a month, deployment in minutes, a dashboard restart button and an available Tokyo region. From the `agent-battle/event` directory, you create the app, add a volume, set the environment variables as secrets and deploy. Both keys are generated with `openssl rand -hex 16`.

```bash
fly launch --copy-config --no-deploy
fly volumes create event_data --size 1 --region nrt
fly secrets set \
  WORKSHOP_KEY=$(openssl rand -hex 16) \
  ADMIN_KEY=$(openssl rand -hex 16) \
  MC_SEED=611578087908456433 \
  EVENT_NAME="Agent Battle — Tokyo" \
  PUBLIC_URL=https://<app-name>.fly.dev
fly deploy
```